**`AnthropicAdminAPI` constructor: key lookup and validation (Python)**

`AnthropicAdminAPI`, the Claude Cookbook's Python wrapper class for Anthropic Admin API endpoints, accepts an optional `api_key` argument. When none is passed, it reads the `ANTHROPIC_ADMIN_API_KEY` environment variable. It raises a `ValueError` when no key is found, and another when the key does not start with `sk-ant-admin`.

```python
class AnthropicAdminAPI:
    def __init__(self, api_key: str | None = None):
        self.api_key = api_key or os.getenv("ANTHROPIC_ADMIN_API_KEY")
        if not self.api_key:
            raise ValueError(
                "Admin API key required. Set ANTHROPIC_ADMIN_API_KEY environment variable."
            )
        if not self.api_key.startswith("sk-ant-admin"):
            raise ValueError("Invalid Admin API key format.")
```